# How to close your personal Claude account and move nothing to your organization

These steps are for members of a Claude Team or Enterprise organization who also have a personal Claude account (one they signed up for themselves) on the same email address and want to close it without transferring any work. "Start fresh" is the option that does this, and the result can't be reversed.

1. **Begin in the organization account.** Go to Settings > Account > Close your personal account. Nothing closes until you confirm.
2. **Choose "Start fresh."** No chats, projects, or other content will go into the organization's workspace.
3. **Decide whether you want a copy.** The next step offers "Download your data," which gives you your chats, projects, and memory but not the original files you uploaded, and "Delete your data," which gives you no copy. Both lead to the same outcome for the account: it closes, and its data will be deleted per Anthropic's data retention practices. The download option isn't available for every account.
4. **Confirm and click "Delete account."** There is no undo. Your Team or Enterprise organization account isn't affected.
5. **Watch your inbox if you asked for a download.** Anthropic sends the link by email after the account closes. Save the file immediately, since the link stops working after 24 hours and may work only once.

Two groups won't find this option. Close your personal account isn't shown if your Enterprise organization has turned on HIPAA readiness or customer-managed encryption keys (CMEK). If you subscribed through the Apple App Store, "Start fresh" becomes available only after that plan has ended.